**The Claude Science sandbox and Apple silicon GPUs**

The Claude Science sandbox, which limits what code can reach, keeps code off an Apple silicon Mac's GPU by default to help protect the Mac. While the GPU is off, PyTorch runs on the CPU and MLX doesn't work. You can turn the GPU on, at a cost: code can then get out of the sandbox and do anything you can do on that Mac. The option is closed to you if your admin requires a sandbox for Claude Code.